A finance operations lead tracks each department's Claude spending in a hand-kept spreadsheet and wants to cap it by team. Her company runs Claude Desktop as a third-party (3P) deployment with a Claude apps gateway, and she is one of the gateway's spend admins.

Claude Desktop v4.23118.0 (2026-11-05) added "Apps gateway admin" to the user menu for this job. There, spend admins set spend limits and pooled budgets and see spend. They can also export spend by group and export the log of spend limit changes, which can replace her spreadsheet. The menu item shows where two conditions hold: people use the gateway's own sign-in, and `bootstrapUrl` is on the gateway's address. If she doesn't see it, those are the two things to check.